Rafael's agent prepares changes overnight, and the manager who approves them often answers the next morning. His job runner can't keep a process alive that long just to wait.

In the Claude Agent SDK, a tool call that needs approval or an answer waits until the `canUseTool` callback returns. That suits a user who replies while the process is running, but not Rafael's manager. When a user might take longer than the process can reasonably stay up, the SDK's alternative is a `PreToolUse` hook that returns the `defer` decision.

With that hook registered, the sequence is as follows. The hook returns `defer`, and the turn ends with the `tool_deferred` stop reason. Once the turn has ended that way, the process can exit. Later, when the manager has responded, Rafael's application resumes from the persisted session, so nothing has to stay running in between.